**Questions about what ZDR ratings cover on the Claude API**

*Does "not stored" under EFS ZDR mean that nothing is kept anywhere?*
It means that Anthropic doesn't store it. Under Enterprise Frontier Safeguards zero data retention (EFS ZDR, in beta), Sealed Safety Data is delivered to the customer's own storage.

*Where and when do the EFS ZDR ratings hold?*
For EFS ZDR, the feature eligibility tables describe `api.anthropic.com` and no other surface. The arrangement starts to apply when the organization's setup takes effect.

*What is kept for a feature rated "Yes (qualified)"?*
A bounded technical artifact is held briefly so that the feature can function, and the table's Details column identifies it. The customer's prompts and Claude's outputs aren't stored.

*Citations are rated "Yes" in the platform features table. Does that carry over to Claude Managed Agents?*
No. That table reports eligibility in the Messages API. Within Claude Managed Agents, features aren't eligible for legacy zero data retention (Legacy ZDR) or for HIPAA readiness, apart from self-hosted Managed Agents under Legacy ZDR.

*Is a ZDR-eligible feature also covered by a Business Associate Agreement (BAA)?*
The two are separate determinations. The web fetch tool carries "Yes" for ZDR and "No" for HIPAA. Because a ZDR arrangement doesn't block a feature like this, a successful response says nothing about BAA coverage. An organization that handles protected health information (PHI) checks the HIPAA Implementation Guide in addition to the eligibility tables before it sends PHI through a feature.